`api.wif.workspaceId` in the MCP tunnel Helm chart's `values.yaml` (Claude Platform, research preview) is set when the tunnel belongs to a workspace other than the organization's default. The Workload Identity Federation rule's service account must also be added to that workspace, because the Tunnels API authorizes against the service account's workspace memberships.

```yaml
api:
  wif:
    workspaceId: "wrkspc_..."
```